**Limiting what an unattended loop can execute**

Once a user approves a command for a session, everything that command goes on to execute inherits the approval. Two practices follow in `/claude-api hillclimb`, where an eval of a Claude-powered app is re-run each round. Approve the single eval runner command only, and keep its dependencies pinned with a lockfile and `npm ci`. The user should be told clearly what they are granting, because this allowlist entry is the loop's security boundary.